**Q: I always thought an Office add-in's manifest was a sort of container, with storage tied to the add-in ID. Is that how Claude for M365 works?**

It isn't. To load Claude for M365, Office reads the manifest, finds the `<SourceLocation>` URL, and opens that URL in an embedded browser. From then on the ordinary web rule applies: the browser assigns storage by the page's address, which consists of its scheme, host, and port. The add-in's ID, version, and display name play no part in the lookup.

A bookmark is the better comparison for a manifest. It points to a site, and deleting it leaves the site's cookies in place. Likewise, the Claude for M365 data belongs to `https://pivot.claude.ai` and not to any particular manifest.